**`ZoomCCItem` and its channel types**

`ZoomCCItem` is the first thing an iOS app builds when it initializes a service in the Zoom Contact Center SDK. The second step is selecting a channel type. The iOS SDK lifecycle reference in the partner-built Zoom plugin, part of Anthropic's `knowledge-work-plugins` GitHub repository, lists four channel types to choose from, with `.ZVA` written in capitals:

```swift
.chat
.video
.ZVA
.scheduledCallback
```